For a hotel group's renovation-budget agent, a developer wants one timeline showing what the agent did and when its work was reviewed. The first design sketch had two data feeds and a merge step.

One feed is enough in Claude Managed Agents (beta, `managed-agents-2026-04-01`). When a session runs an outcome, meaning a task that a separate grader scores against a rubric, the grading events travel on the standard event stream next to the usual `agent.*` and `session.*` events. They are available through `sessions.events.stream` or `sessions.events.list`. Three types cover grading:

- `span.outcome_evaluation_start`: the grader began scoring an iteration.
- `span.outcome_evaluation_ongoing`: a heartbeat while it runs.
- `span.outcome_evaluation_end`: it finished that iteration.

```python
def is_grading_event(event_type: str) -> bool:
    return event_type.startswith("span.outcome_evaluation_")
```

With this Python check, the timeline can style review rows differently from agent rows.